**Output/Formatting (O) criteria**

Output/Formatting, the O bucket in Anthropic's k12-teacher-skills rubrics, evaluates the generated artifact itself. Its criteria cover correct file structure, appropriate length, separation of teacher-facing from student-facing material, universal design features and teacher rationale notes. The evals README says these criteria exist because a pedagogically strong lesson plan that is too long, confusingly formatted or missing student materials has limited real-world utility.